**Q: Mod pane in Claude Code cuts off its content. Keys to scroll?**

With keyboard focus on the pane, Claude Code's `Pane` keybinding context gives you six scrolling keys by default:

| Key | Action | Effect |
| :- | :- | :- |
| Up | `pane:scrollUp` | Scroll up |
| Down | `pane:scrollDown` | Scroll down |
| PageUp | `pane:pageUp` | Up a page |
| PageDown | `pane:pageDown` | Down a page |
| Home | `pane:top` | Jump to the top |
| End | `pane:bottom` | Jump to the bottom |

Up and Down scroll when the pane has more rows than it can show. If focus is still in the prompt, Ctrl+X Tab (`abovePrompt:focus`) moves it into the band above the prompt and then to each open pane drawn by a mod.